Work moves between the agents of a Claude Managed Agents workflow run (beta) in two ways. The workflow program, written by the session's agent, can take what one agent returned and pass it to a different agent. The agents also share files, since they all use the session's sandbox. A program can combine this with launching many agents simultaneously, a pattern named fanning out.